**A registry change that does nothing**

Dmitri, a Windows administrator, wants Claude Desktop's policy values to apply in Code, the embedded Claude Code interface in Claude Desktop on third-party (3P). He set `parentSettingsBehavior` to `"merge"` in the `HKLM` registry policy for Claude Code, and nothing changed.

His deployment uses the Claude API as the inference provider, and the organization that owns the credential has server-managed settings, which Code sessions request from Anthropic. While those settings apply, Claude Code by default ignores most keys in its file, OS profile, or `HKLM` registry policy on the device. A `"merge"` set in any of those places has no effect.

The value belongs in the server-managed settings. Setting `parentSettingsBehavior` to `"merge"` there keeps Claude Desktop's policy values, layered under the Claude Code policy:

```json
{
  "parentSettingsBehavior": "merge"
}
```